**Edited content outlasts a competing deletion**

Whichever side holds new text for a memory keeps it when the other side has deleted that memory since the previous sync. An agent that removes a file finds it written back if the stored memory changed in the meantime, and nothing tells the agent why. A memory removed from the store is recreated if the agent modified its file in the meantime. Your worker applies this at its next sync, as part of conflict resolution for `access: "read_write"` memory stores in Claude Managed Agents self-hosted sandboxes (beta).